**`client.Beta.Organization.TelemetryDestinations.Workspaces` (Anthropic Go SDK, beta)**

`client.Beta.Organization.TelemetryDestinations.Workspaces` is a beta service in anthropic-sdk-go, the Anthropic SDK for Go. It is nested under the organization's telemetry destinations service and deals with the workspaces of a telemetry destination. The service has three methods. `List` returns a destination's workspaces, `Add` adds a workspace to a destination, and `Remove` removes one.

```go
client.Beta.Organization.TelemetryDestinations.Workspaces.List(ctx, destinationID, listParams)
client.Beta.Organization.TelemetryDestinations.Workspaces.Add(ctx, workspaceID, addParams)
client.Beta.Organization.TelemetryDestinations.Workspaces.Remove(ctx, workspaceID, removeParams)
```

Here `client` is the SDK client, `ctx` is a `context.Context`, and each method has its own params struct type.